`client.beta.agents.create(...)` in the Python SDK stores a new agent, the reusable configuration that sessions of Claude Managed Agents (beta) reference by ID. With `client` already set up as an SDK client, this call defines a coding agent:

```python
agent = client.beta.agents.create(
    name="Coding Assistant",
    model="claude-opus-5-6",
    system="You are a helpful coding agent.",
    tools=[
        {"type": "agent_toolset_20260401"},
    ],
)
```

Developers who prefer the command line can create agents with curl or the `ant` CLI.